Marco runs the back end for a bike rental company. His first attempt at automatic replies sent Claude only the customer's message, and the drafts lacked company details and house style. He assumes he now needs a multi-step system.

A single request on Claude Platform can hold more than the message. It is one Messages API request with one answer back, and along with the ticket it can carry reference material and examples. Marco's code looks up the help articles relevant to that ticket and includes them. He also adds a few past replies he liked, as examples for Claude to follow. All of this still goes out as one request.

For many features, a single request built this way is usually enough. Marco tests this version on real tickets before he considers a workflow of several requests.